**The app's owner hasn't replied about my proposed eval inputs. OK to push ahead with grading and catch up later?**

Hold off. When building an eval for a Claude-powered app, work shouldn't proceed past input selection until the owner has looked at the inputs and said yes. A reply of "mostly, but..." isn't a yes either: fix the reservation and show the set again. This sign-off is what makes the owner trust the final number. Skip it, and you get an eval that is technically runnable and ignored in practice. To make the review easy, put the inputs in whatever viewer or notebook the owner already uses for prompts and transcripts.